# Review Comments: Shipping an MCP-Served Skill as a ZIP File

**Proposed change:** An MCP (Model Context Protocol) server that implements the Skills Extension, SEP-2640 (created 2026-04-23, Final), would advertise each Agent Skill as a single ZIP file and stop serving the skill's files as separate resources.

**Comment 1, blocking.** This design follows an earlier revision of SEP-2640. That revision did permit a skill entry to advertise ZIP and gzip-compressed tar archives of the full directory as an alternative alongside the skill's `uri`. The Core Maintainers removed the option during review, so the final extension has no archive distribution. Please keep each file available as its own resource.

**Comment 2, blocking.** An archive-only skill is exactly the case the maintainers wanted to prevent. A host that implements individual-file reads alone could not read it. Offering two forms of one skill would force hosts to implement both, and the single form exists so that every conforming host can read every conforming skill.

**Comment 3, on the motivation.** The goals are understandable, and they match what archives were meant to provide: one `resources/read` call for a multi-file skill in place of one call per file, plus UNIX file metadata (executable bits and symlinks) that separately served resources cannot express. The SEP accepts losing both. A skill with many supporting files needs a round trip for each file, and executable bits and symlinks have no representation.

**Comment 4, on performance.** Hosts fetch files only when they need them. The number of round trips therefore follows the files a session uses and does not grow with the total size of the skill.